**Where audience, priority and modification time go in an MCP resource**

When a Model Context Protocol (MCP) server describes a resource's intended audience, importance and last modification time, it groups the three values in a nested object inside the resource definition. A Markdown file titled "Project Documentation" shows the placement of `audience`, `priority` and `lastModified`:

```json
{"uri": "file:///project/README.md", "name": "README.md", "title": "Project Documentation", "mimeType": "text/markdown", "annotations": {"audience": ["user"], "priority": 0.8, "lastModified": "2025-01-12T15:00:58Z"}}
```

That nested object is optional in specification version 2026-07-28, and its key is `annotations`.